**Before I create our first Claude user profile: which organization should it live in, and do our internal experiments get one too?**

Create user profiles in the organization that handles your end-customer traffic. Your internal experiments count as your own usage, and that needs no user profile. Whether your own usage should have a separate organization is something to ask your Anthropic account team, or Anthropic support if you don't have an account team.

The answer changes if you use Claude through a cloud platform. In that case the platform determines which organization holds your user profiles and how you send their IDs on requests. Check how your platform handles both before you create the first user profile.